**Briefing: Anthropic's Claude Code webinar with power users from Lightspeed portfolio companies**

*What it is.* "Claude Code Best Practices: Power User Insights from Lightspeed Portfolio Companies" is an Anthropic webinar offered on demand. Anthropic presents it as a technical session that shows its best practices for getting the most from Claude Code.

*What the power users share.* The session features power users of Claude Code, and Anthropic's description names three kinds of material that they bring. One is advanced techniques. Another is quantified insight into ROI, or return on investment. The third is practical guidance on evolving from traditional coding to AI-powered development supervision.

*What is shown live.* The webinar includes live demonstrations of subagents, hooks and advanced workflows. According to Anthropic's description of the event, these are what top technical leaders use to 10x their productivity. That multiplier is Anthropic's own wording in describing the session and is attributed to those leaders' use of the demonstrated techniques.

*How the parts relate.* The webinar combines Anthropic's best practices with the experience of the power users it features. The demonstrations show the techniques in use, the ROI material puts numbers on the results, and the guidance deals with the change in working style from conventional coding to supervising AI-powered development.